If deal terms or returns inputs are missing while an investment committee memo is being drafted, Claude is told to ask for them and not to assume them. A deal's price, structure or financing that has not been provided, for example, calls for a question rather than a guess. The rule comes from the ic-memo skill in the valuation-reviewer agent plugin of Anthropic's anthropics/financial-services repository.